**My environment never implemented zoom. Am I still paying for it in every Claude computer use request?**

Yes, unless you switch it off, because `zoom` is enabled by default on `computer_toolset_20260801`. Disable it in `configs`:

```json
{
  "type": "computer_toolset_20260801",
  "configs": {
    "zoom": { "enabled": false }
  }
}
```

This removes about 410 input tokens from the toolset's definition overhead of roughly 4,500. To preview the saving, estimate both versions of the request with the token counting endpoint before sending. After a real call, the `usage` field of the response holds the exact count. If clicks later land near small targets but miss them, consider implementing `zoom` instead, since it lets Claude inspect a region at full resolution.